**Is JAKALA still just piloting Claude?**

Its leadership says that stage is over. Marco Di Dio Roccazzella, Global Managing Director of JAKALA's Data and AI Business Line, said in Anthropic's case study: "AI at JAKALA is not a pilot anymore." He called it "the default operating mode of the company." The case study describes Claude running on two tracks at the Milan-headquartered data and AI company. Claude Enterprise is deployed to more than 3,000 employees, and production agents built on the Claude Agent SDK are deployed in client environments.